# How to build a client that streams JSON outputs from the Claude API

JSON outputs (`output_config.format`) are the structured outputs feature that makes Claude return JSON matching your schema. These steps prepare a client to receive that JSON as a stream, using a report with a short `title` and a long `summary` as the example.

1. **Set the idle timeout above 30 seconds.** A structured outputs stream can pause for a long time. While it does, the API sends `ping` events, and the gap between two of them can be 30 seconds. A timeout of 30 seconds or less could drop a connection that is still working.

2. **Don't hard-code a piece size.** The size of streamed pieces might change, so collect whatever arrives and avoid logic tied to a particular length.

3. **Update the display by field.** JSON outputs come one key and value at a time, so `title` and `summary` appear as separate steps.

4. **Allow for a change of pace in long text.** After the first 200 bytes of a long string such as `summary`, the rest usually streams word by word. This isn't guaranteed: some values can arrive all at once, such as a string with a `format` or `pattern` keyword. The display has to accept a whole value too.

5. **Check the stop reason before acting.** The `message_delta` event holds the stop reason, which tells you why the response ended. A refusal or the token limit can cut a response short, so inspect that value first, and only then use the report.